Every Sunday night an amateur football league's website needs standings, goal averages and trend numbers computed for hundreds of divisions. Nobody waits on the answers. The developer currently loops over the divisions one call at a time, assuming that requests in which Claude runs code can't be submitted in bulk, or would cost differently if they were.

Neither assumption holds. The Claude API's code execution tool can be included in requests sent through the Messages Batches API, with a tool entry such as:

```json
{"type": "code_execution_20250825", "name": "code_execution"}
```

Code execution tool calls made through batches are priced the same as those in regular Messages API requests, with no surcharge and no discount on those calls. The usual terms apply: billing by execution time, unless `web_search_20260209`, `web_fetch_20260209` or a later version is in the request, in which case code execution adds no charge beyond tokens.